**Side by side: `set` and `approve` in the Spend Limits API**

Two calls in the Claude Enterprise Spend Limits API write the same per-user spend limit row, and both need an Enterprise Admin API key with `write:spend_limits`. They differ in what identifies the member and in what else changes.

| | Set an override | Approve a request |
| --- | --- | --- |
| Endpoint | `POST /v1/organizations/spend_limits` | `POST /v1/organizations/spend_limit_increase_requests/{id}/approve` |
| Target | A `scope` naming the user | The ID of a pending request |
| New limit | `amount` from the admin | `amount` from the admin |
| Pending request | Not transitioned | Becomes `approved` |

With the Python SDK, the direct route names the user:

```python
import anthropic

client = anthropic.Anthropic()

client.beta.organization.spend_limits.set(
    scope={"type": "user", "user_id": "user_01AbCdEfGh"}, amount="75000"
)
```

`"user"` is the only `scope.type` this endpoint takes. Defaults for a seat tier, a group or the whole organization are configured in claude.ai settings.

The approval route names an increase request, which is the record created when a member asks for more usage in claude.ai:

```python
client.beta.organization.spend_limits.increase_requests.approve(
    "slir_01AbCdEfGhIjKlMnOpQrSt", amount="75000", suppress_notification=True
)
```

An increase request contains no desired figure, so the admin picks the new limit at approval time. `suppress_notification=True` turns off the email that Anthropic otherwise sends the member about the approval.

In both calls `amount` is a string in minor units of the billing currency. For USD that means cents, so `"75000"` is $750.00 and `"750"` would be $7.50.

When a member has a pending request, resolve it with `approve`. When nobody has asked and an admin simply wants a different limit for one member, `set` does the job.